Seeing "Projects aren't available to you right now" or "Project coordinator is off for your organization" on a Team or Enterprise plan calls for a word with an Owner, and so does finding no **Projects** item at all. If you hold a custom role, have the Owner review which permissions that role needs. In each of these cases, what you are asking the Owner to turn on is Claude Code Projects, the public beta feature where Claude starts a thread for each task you send.